**Q: I haven't connected my email to Claude. I gather the candidate messages are still usable without that. True?**

True. Without a mail connector, the hiring-screener skill in Anthropic's Small Business plugin makes the grouped list of candidate messages the deliverable. It is the same list the owner would otherwise approve before sending, sorted into groups such as interview invites, holds and declines. Every message appears in full, labelled with its recipient, ready for you to paste and send yourself.

The skill does not regard this as a lesser result. As it puts it, "Nothing about that is degraded — the writing and the sorting were the work."